**`ui.render hook skipped: returned the wrong shape` in Claude Code**

A `hook skipped` line like this one, in the transcript or the debug log, names the mod and the reason that its tree didn't validate:

```text
first-mod: ui.render hook skipped: returned the wrong shape (a tree Pane refuses: Box prop "flexDirection" must be one of row, column, row-reverse, column-reverse)
```

The visible symptom is a pane or band that is empty or shows Claude Code's usual content. Fix what the reason names. For a reason that is cut short, write a debug log with `claude --debug` and search it for `a hook returned a tree that does not validate`.